**Doesn't the Intuition Pumps skill say that the more constraints I put on a project, the more creative I'll be?**

Only half of that matches. The relevant principle in the Intuition Pumps skill, from Anthropic's bio-research plugin, is called "Fix One Parameter at a Time," and it reads: "Constraints engender creativity, but too many constraints prevent it." Constraints help, then, up to a point.

The skill illustrates both extremes among its common traps. A goal as open as "I want to do impactful work in cell engineering" leads to paralysis. A plan that fixes the technique, the cell types and the context at the outset fails if any of its assumptions fails.